A script that groups access records by organization has to handle reads made with a parent organization's key. When such a key fetches Security posture results from the Compliance API (`GET /v1/compliance/organizations/{organization_id}/security_posture`), the resulting `compliance_api_accessed` activity carries `null` in `organization_uuid`. Grouping on that field would put all of those reads together, whichever linked organization each one targeted. The organization that was actually read is named elsewhere in the same activity, in its `url` field.